**Session-keyed state and auth binding in the SEP-2567 survey**

Session-keyed application state appeared in 2.5% of the 1000 open source Model Context Protocol (MCP) server repos surveyed for SEP-2567 (created 2026-03-11). These servers migrate to explicit handles or to the auth principal. Auth binding, meaning JWT claims or a PKCE verifier keyed on the session, appeared in 0.5%. The replacement there is a server-generated nonce or the token subject. Both groups used the session ID for application semantics.